**The `project_tags` response to an update**

`project_tags` is the object returned by `client.beta.organization.apps.projects.tags.update`, the Python SDK method for changing Claude Enterprise project tags (Admin API, beta). It holds `claude_project_id` and a `tags` map with all of the project's tags after the change. The request alters only the tags it names, and it alters nothing if the API refuses any one of them.

```json
{
  "type": "project_tags",
  "claude_project_id": "claude_proj_01KGp4eZNug9ri4kE35RSppq",
  "tags": {
    "cost_code": "CC-4410",
    "team": "research"
  }
}
```